A code-review tool sometimes loads whole repositories, pushing prompts past 200k input tokens. Its developer is writing a cost estimator for the quicker-output option and wonders whether very long prompts need a separate price bracket and where caching adjustments belong.

Claude's fast mode (`speed: "fast"`) is priced as a multiplier on standard rates, and that pricing holds across the full context window, including requests over 200k input tokens. For Claude Opus 5.5, the fast mode price is $8 USD per million input tokens and $40 USD per million output tokens. Two adjustments stack on it: prompt caching multipliers and the data residency multiplier both apply on top of fast mode prices. The estimator should begin from the model's fast mode rate, then apply whichever of those multipliers the request involves, taking their values from Anthropic's Pricing page.